**Q: We already use Revyl's command-line tool for our builds and tests. I'm guessing the Claude plugin doesn't take that over?**

Correct. Building apps and running tests are not done through the Revyl plugin for Claude; both stay in the Revyl CLI, Revyl's command-line tool. The plugin covers a different set of tasks: listing your organization's apps and their latest builds, opening the Revyl Atlas map of screens and flows, checking which device sessions are running, starting and stopping live iOS and Android cloud devices, and taking screenshots of a running device. You can have Claude show you a build in the app list, but producing that build remains a job for the CLI.